Before approving a design for an internal agent, an engineering manager asks his team whether summarizing conversations and keeping external notes are proven in a real product or are only ideas from a tutorial.

Claude Code is an example that the team can point to. It employs several context management strategies in production. For long conversations it uses compaction, which distills the context window into a high-fidelity summary so work can continue. For cross-session persistence, meaning knowledge that lasts from one session to the next, it uses two complementary memory systems.

The pairing reflects two separate problems: compaction handles growth within a conversation, and memory handles what must survive afterward. To build with the same strategies, the team can use Anthropic's API, which offers server-side compaction and the memory tool, plus context editing with tool-result clearing for bulky tool output.